A reader checking a rebalance memo's figures is shown the reference that governs them, under the same name that the Data Note of the drift analysis gives it. Alongside that reference come the client's stated objective or risk profile, the date of the investment policy statement (IPS) and the date it was last reviewed. These items make up Client Objective & IPS Reference, the opening part of the Rebalance Rationale Memo in Anthropic's Claude for Financial Advisors plugin.